**A schema for a TODO report**

Kenji maintains an open-source library and wants a weekly report with a count of TODO comments and the location of each. He is unsure how to spell out that shape so that every run returns the same fields.

Structured outputs in the Claude Agent SDK take a JSON Schema for this purpose. The top-level object requires `todos` (an array) and `total_count` (a number). Each item has `text`, `file`, `author` and `date` as strings and `line` as a number, but only `text`, `file` and `line` are required, since git blame data may be missing. In Python:

```python
todo_schema = {
    "type": "object",
    "properties": {
        "todos": {
            "type": "array",
            "items": {
                "type": "object",
                "properties": {
                    "text": {"type": "string"},
                    "file": {"type": "string"},
                    "line": {"type": "number"},
                    "author": {"type": "string"},
                    "date": {"type": "string"},
                },
                "required": ["text", "file", "line"],
            },
        },
        "total_count": {"type": "number"},
    },
    "required": ["todos", "total_count"],
}
```

Kenji passes it as `output_format={"type": "json_schema", "schema": todo_schema}` in `ClaudeAgentOptions`.